# The federation issuer for a Microsoft Entra tenant

Workload Identity Federation lets an Azure workload trade a JSON Web Token (JWT) from Microsoft Entra ID for a short-lived Claude API access token. On the Anthropic side, the tenant's Entra issuer is registered as a *federation issuer*. For managed identities that receive v2.0 tokens, the record reads:

```json
{
  "name": "azure-prod-tenant",
  "issuer_url": "https://login.microsoftonline.com/<TENANT_ID>/v2.0",
  "jwks": { "type": "discovery" },
  "max_jwt_lifetime_seconds": 86400
}
```

**`issuer_url`** contains the tenant ID, and every Entra tenant that you federate gets an issuer record of its own. The URL above is the v2.0 form. In the Claude Console's **Connect workload** wizard, you get it by choosing **v2.0 (login.microsoftonline.com)** in the **Token issuer** selector of the **Microsoft Entra** tile. That selector starts on v1, a default meant for tenants whose existing app registrations emit v1.0 tokens.

**`jwks`** is set to discovery mode. Entra publishes an OpenID Connect (OIDC) discovery document at the tenant-specific issuer URL, which is why this mode is the one to use.

**`max_jwt_lifetime_seconds`** is the longest token lifetime that the issuer accepts. Its default is 1 hour, too short for a managed identity. Azure issues these tokens with as much as 24 hours between `iat` (issued at) and `exp` (expiry), caches the token for each resource over that window, and gives you no means of forcing an early refresh. Under the 1-hour default the exchange is refused with an opaque `401` `authentication_error` whose message is `Authentication failed`. Setting `86400` admits the tokens. The cost is that an Entra token that leaks remains exchangeable for longer.